Late in a long afternoon, freelance developer Camille is having Claude Code rename a module across her client's project. Her claude.ai plan's 5-hour usage limit hits partway through, yet Claude keeps editing. A new line under the prompt starts like this:

```text
Usage limit reached · wrapping up · limit resets 3:45pm · clau.de/wrap-up
```

Claude is using a wrap-up allowance. When the 5-hour limit is reached in the middle of a task, Claude can keep working briefly to reach a stopping point. That work still counts toward her weekly limit.

After the allowance ends, Camille has two ways forward. She can run `/usage-credits` at the Claude Code prompt to keep working, or she can wait for the reset. The Help Center article "Claude Code Wrap-Up Allowance" explains who is eligible and how often the allowance applies.